A solar installer's office manager notices that web inquiries often wait until the next morning for a reply. She wants each one contacted quickly and a reminder left for the salesperson in HubSpot.

The Zapier for Sales plugin on the Claude marketplace has a component for this called `new-lead-follow-up`. It texts or emails new leads within minutes through Quo, Twilio, RingCentral or the CRM, the customer relationship management system that holds the lead. Through Zapier, it also creates follow-up tasks in Follow Up Boss, HubSpot or Pipedrive. It can run once or for every new lead. Since her problem repeats with each inquiry, she would have it run for every new lead, so that the message goes out and the follow-up task is created in HubSpot.